**Q: So with Anthropic's clinical-trial-protocol skill, every adverse event has to reach the sponsor within 24 hours?**

No. The clinical-trial-protocol skill (anthropics/healthcare repository) separates routine from immediate reporting. Non-serious adverse events travel to the sponsor by scheduled data transmission, typically weekly or monthly, and the sponsor monitors that data for trends and signals.

Serious adverse events (SAEs) follow the fast track. The site phones or emails the sponsor's safety contact within 24 hours of becoming aware that an event meets SAE criteria. That first report may be preliminary if full information is not yet available. The complete SAE report form follows within 24-48 hours, and updates continue as information arrives until the event resolves. Pregnancies and events of special interest also go to the sponsor within 24 hours.